**Where the HTML lives and how a tool refers to it**

For an MCP tool to have its own interface in Claude, the server must hold the HTML somewhere and the tool must say where that is. The HTML becomes the content of an MCP resource with a `ui://` URI, for instance `ui://quickstart/dice`. The tool then names that URI in its metadata, under the field `_meta.ui.resourceUri`:

```js
_meta: { ui: { resourceUri: 'ui://quickstart/dice' } },
```

Taken together, the `ui://` resource and the pointer on the tool are what make up an MCP App on the server.